**Q: New to MCP Apps here. What files should my TypeScript project have, and where does each one go?**

A typical MCP App project keeps the server code apart from the UI code. The layout looks like this:

```
my-mcp-app/
  package.json
  tsconfig.json
  vite.config.ts
  server.ts
  mcp-app.html
  src/
    mcp-app.ts
```

The server lives in `server.ts` at the project root. Its job is to register the MCP tool and serve the UI resource. The UI consists of `mcp-app.html`, which is the page, and `src/mcp-app.ts`, which is the TypeScript module that communicates with the host. The other three files (`package.json`, `tsconfig.json` and `vite.config.ts`) hold the project's configuration for npm scripts, TypeScript and the Vite bundler.